# The two sides of the Linear bridge compared

Linear's Agent Platform and Claude Managed Agents share neither a wire format nor credentials, so the setup guide for the Linear quickstart in `anthropics/claude-quickstarts` describes a bridge server as mandatory today. The bridge holds the keys for both services, and each side is configured differently.

| | Linear side | Anthropic side |
|---|---|---|
| What the bridge translates | An incoming @mention into a `user.message` | A session going idle into a Linear comment |
| What you set up | An OAuth app | A webhook endpoint |
| Where | `linear.app/<your-workspace>/settings/api`, in the OAuth Applications section under Administration → API | The Console's Webhooks page |
| How to limit what reaches the bridge | Set `LINEAR_ALLOWED_ORG_IDS` | Subscribe to `session.status_idled` and `session.status_terminated`, not "All events" |
| When a separate workspace helps | Testing, if you are not an admin: a free personal workspace | Production: consider a dedicated workspace, so there are no unrelated sessions to discard |

On the Linear side, only workspace admins can create OAuth apps. The creation form insists on a Developer URL, but the value is merely a link displayed on the consent screen, and any real `https://` address is accepted.

`LINEAR_ALLOWED_ORG_IDS` holds organization IDs separated by commas. One use is to pin the single Linear workspace that the bridge serves; another is to serve several. Every install writes the organization ID to the server log. Handing the bridge to a different Linear workspace means deleting `.linear-tokens.json` and installing again.